A 403 from a Compliance API chat or file endpoint, received while using an Admin API key from Claude Console, points to the key type. The response names the scope that the endpoint family needs. Content and directory endpoints require scopes that a Console Admin API key cannot carry, so creating another one won't help. The fix is a key created in claude.ai with the needed scope: a Compliance Access Key. Standalone Claude Console organizations, which have no parent, cannot create one.